**Checking what an MCP prompt template produces**

After writing a prompt template for an MCP server, the quickest check that it produces the intended messages is to preview it with real argument values. In the MCP Inspector web client you pick the template from a list, enter its arguments, and read the generated messages on screen. This happens in the Prompts tab, which the Inspector shows for servers with the `prompts` capability.